**Availability sheet: custom tools in Claude Managed Agents self-hosted sandboxes**

Custom tools are tools that an agent calls and your own code executes. A self-hosted sandbox worker can be that code. This sheet collects where the feature runs and on what terms.

**Status and platforms.** The feature is beta on the Claude API and beta on Claude Platform on AWS. Its beta header is `managed-agents-2026-04-01`.

**Google Cloud.** On Claude Models on Google Cloud (Anthropic managed), you write the worker yourself. It authenticates with Google Cloud credentials where other workers use the environment key, and it must send each custom tool's result as a `user.custom_tool_result` event.

**SDK languages.** `EnvironmentWorker`, the class with which you register tool implementations, ships in the Python, TypeScript and Go SDKs and in no others. Tools go in through a factory named `tools`; Go names it `ToolsFunc`.

**Supported models, by family.**

| Family | Model IDs |
|---|---|
| Fable | `claude-fable-5-2`, `claude-fable-5-1`, `claude-fable-5` |
| Mythos | `claude-mythos-5-2`, `claude-mythos-5-1`, `claude-mythos-5`, `claude-mythos-preview` |
| Opus | `claude-opus-5-6`, `claude-opus-5-5`, `claude-opus-5`, `claude-opus-4-8`, `claude-opus-4-7`, `claude-opus-4-6`, `claude-opus-4-5-20251101` |
| Sonnet | `claude-sonnet-5-6`, `claude-sonnet-5-5`, `claude-sonnet-5`, `claude-sonnet-4-6` |
| Haiku | `claude-haiku-5-5`, `claude-haiku-4-5-20251001` |

**Data retention.** Managed Agents is not eligible for zero data retention (ZDR). One exception exists: self-hosted Managed Agents under Legacy ZDR. A session is a stateful resource, and its transcript remains stored until you delete it.